A high school computer science teacher was running one of the lessons on Bedrock with her students when an exercise kept failing the same way. She wanted to tell whoever maintains the course, and she also had an idea for a small improvement.

The course is the Amazon Bedrock edition of Anthropic's Prompt Engineering Interactive Tutorial, kept in the anthropics/courses repository on GitHub. Its CONTRIBUTING.md file says that bug reports and feature suggestions both go in the GitHub issue tracker. Before filing, she is asked to look through the existing open issues and the recently closed ones, to make sure somebody else hasn't already reported the same thing. If she finds no match for the failing exercise or for her idea, she can file each as an issue in that tracker.